**A 429 from the Claude Messages API always means I'm sending requests too fast, correct?**

Not always. The Messages API also uses HTTP 429 for the error code `enforced_spend_limit_reached`, which means that you've reached the monthly spend cap. To tell the two apart, catch the code first and the status second. In the latest Python SDK, the branches look like this:

```python
try:
    client.messages.create(
        model="claude-opus-5-6",
        max_tokens=1024,
        messages=[{"role": "user", "content": "Hello, Claude"}],
    )
except anthropic.EnforcedSpendLimitReachedError as e:
    print("Monthly spend cap reached:", e.api_message)
except anthropic.RateLimitError as e:
    print("Rate limited. Request ID:", e.request_id)
```

Swap them and `anthropic.RateLimitError` catches the spend-cap error too, because it matches the 429. The rule extends to any error code that you handle: its branch goes before every broader branch.